`vault_credential_validation` is the object returned by `mcp_oauth_validate`, which diagnoses an `mcp_oauth` vault credential in Claude Managed Agents (beta). It contains `credential_id`, `vault_id`, `validated_at`, `has_refresh_token`, `status`, `mcp_probe` and `refresh`. The `mcp_probe` field includes the failed MCP handshake step, and `refresh` includes the outcome of the attempted refresh:

```json
{
  "type": "vault_credential_validation",
  "credential_id": "vcrd_01ABC...",
  "vault_id": "vlt_01XYZ...",
  "validated_at": "2026-04-29T17:12:00Z",
  "has_refresh_token": false,
  "status": "invalid",
  "mcp_probe": {
    "method": "initialize",
    "http_response": {
      "status_code": 401,
      "content_type": "application/json",
      "body": "{\"error\":\"invalid_token\"}",
      "body_truncated": false
    }
  },
  "refresh": {
    "status": "no_refresh_token",
    "http_response": null
  }
}
```